Moving averages, MACD, RSI and Fibonacci levels are the four technical analysis methods named on a Claude marketplace page for a cryptocurrency plugin. MACD stands for moving average convergence divergence, and RSI for relative strength index. A Claude user who wants to perform technical analysis on crypto markets with these methods is offered them through CoinMarketCap MCP, the toolset of the CoinMarketCap plugin.